# How to log tool discoveries from a streamed Claude Messages API response

Monitoring which tools Claude discovers is a recommended way to refine descriptions when you use the tool search tool, the server-side tool that loads deferred definitions on demand. With streaming enabled, the data arrives as events.

**1. Detect the search.** Watch for a `content_block_start` whose block has type `server_tool_use`, an id beginning with `srvtoolu_`, and a name such as `tool_search_tool_regex`.

**2. Record the search input.** It follows in `content_block_delta` events of type `input_json_delta`:

```sse
event: content_block_delta
data: {"type": "content_block_delta", "index": 1, "delta": {"type": "input_json_delta", "partial_json": "{\"pattern\":\"weather\"}"}}
```

**3. Allow for a gap.** The stream pauses while the search runs.

**4. Record the result.** Another `content_block_start` delivers it:

```sse
event: content_block_start
data: {"type": "content_block_start", "index": 2, "content_block": {"type": "tool_search_tool_result", "tool_use_id": "srvtoolu_xyz789", "content": {"type": "tool_search_tool_search_result", "tool_references": [{"type": "tool_reference", "tool_name": "get_weather"}]}}}
```

Store each `tool_name` beside the pattern, using `tool_use_id` to pair the result with its search. Claude then carries on with the discovered tools.

**5. Count searches from these blocks.** `usage.server_tool_use` will not give you the number. It has no tool search field, because tool search is not metered as its own server tool. Definitions loaded by a search are counted as input tokens, like any tool definition.

**6. Act on the log.** Rewrite the descriptions of tools that are missed, and check that the system prompt has a section naming the tool categories on offer, such as "You can search for tools to interact with Slack, GitHub, and Jira."